**Why mod text is cut or hidden in the VS Code chat panel**

Text from a Claude Code mod can be truncated in the VS Code extension for two reasons: a toast notification ran past 500 characters, or a status line went beyond 200 characters or two rows. The text can also vanish for a while, which happens whenever a permission request or dialog is on screen. Both kinds of text live directly above the prompt box, where each mod gets a single status line and a narrow panel also places panes. That area is the panel's stack of toasts and status lines.